The Get Invite endpoint of the Claude API uses the HTTP method `GET` and the path `/v1/organizations/invites/{invite_id}`. The segment in braces is a placeholder that the caller replaces with the ID of the organization invite to retrieve. On the host `api.anthropic.com`, with the ID held in a shell variable, the full URL looks like this:

```
https://api.anthropic.com/v1/organizations/invites/$INVITE_ID
```